**Q: Anthropic's "State of Cybersecurity" webinar: what evidence on AI attackers was it supposed to draw on?**

It was announced as drawing on Anthropic's own published threat research. The webinar, titled in full "The State of Cybersecurity: What Frontier AI Changes for Security Leaders" and scheduled for Nov 5, 2026, was to have speakers from Anthropic walk through what that research shows about how attackers use AI. One of the listed learning points was "How attackers are using AI today, based on Anthropic's published threat research." The announcement paired the attacker side with the defender side, since the speakers were also to cover what security leaders are changing in their programs as a result.